# Troubleshooting: Claude Code auto mode isn't using `CLAUDE_CODE_AUTO_MODE_MODEL`

**Symptom.** On Claude Code v2.1.302 or later, you set `CLAUDE_CODE_AUTO_MODE_MODEL` to choose the classifier, the model that reviews Claude's actions in auto mode. Something else is checking your actions, or checked actions are all denied.

Work through these five causes in order.

**1. The server reviews the session.** When `/status` shows **Auto mode server** as **Enabled**, server-side review checks your actions. This is expected and needs no fix. For actions that the server skips, continue with the next causes.

**2. Anthropic configured the classifier model.** When the debug log reports an Anthropic-configured classifier model, that model checks your actions. There is nothing to change.

**3. A model policy excludes your model.** The default classifier model checks your actions instead. Set a model that the policy allows.

**4. Claude Code doesn't accept the model as a classifier.** Claude Opus 5 or later and Sonnet 5.5 or later are not accepted in this variable. The default classifier model does the checking until you set another model, such as `claude-sonnet-4-6`.

**5. Your provider can't serve the model.** No model checks your actions in this case. The checks fail, so Claude Code denies each action it checks. Set a model that the provider serves, or remove the variable.

Causes 1 through 4 leave some reviewer in place, while cause 5 leaves none. If every checked action is denied after you set the variable, confirm that your provider serves the model ID you entered.